**`region`, `workspace_id` and `base_url` on `anthropicAws`**

An `anthropicAws` upstream connects the Claude apps gateway (Claude Code v2.1.198 or later) to Claude Platform on AWS and has two required fields. `region` holds an AWS region in lowercase letters, digits and hyphens, from which the gateway derives `https://aws-external-anthropic.<region>.api.aws`. `workspace_id` is sent as a header on every request because the platform requires it. `base_url` is optional and overrides the derived endpoint.

```yaml
upstreams:
  - provider: anthropicAws
    region: us-east-1
    workspace_id: wrkspc_...
    auth: {}
```